**Spend limit messages in Claude Desktop on an LLM gateway**

Claude Desktop can display an organization's own wording when that organization's LLM gateway enforces a budget or spend limit. A user who reaches the limit and gets blocked reads the message that the gateway supplied. The gateway's operator also has two options before the limit is reached: show users their limits, or warn them in the operator's own words that a limit is near.